When an AI app or agent manages Render infrastructure on someone's behalf, the question of which workspace it acts in is settled by the user, who picks one, and every action is limited to that workspace. The tools `list_workspaces`, `select_workspace` and `get_selected_workspace` are the ones that deal with workspaces. They belong to Render's official MCP server, listed in the Claude marketplace as the Render connector.